The patent license in the claude-code-playground Individual Contributor License Agreement (CLA) v2.2 includes a termination clause in Section 3. It applies if any entity institutes patent litigation against the contributor or any other entity, including a cross-claim or counterclaim in a lawsuit, alleging that the contribution, or the Work (the Anthropic, PBC product contributed to), constitutes direct or contributory patent infringement. Any patent licenses granted to that entity under the agreement for that contribution or Work then terminate as of the date the litigation is filed.